**When extra script output blocks an MCP connection**

An additional line or JSON key on standard output from a secret-printing script is enough to keep a remote MCP server from connecting in Claude Desktop on 3P (third-party). The app accepts only `{"clientSecret": "…"}`, and it expects exit code `0` within 30 seconds. Because the script is called without arguments at every connection and at every background sign-in renewal, a script that never prompts is the right choice. These requirements belong to `oauth.clientSecretHelper` in `managedMcpServers`.

```sh
#!/bin/sh
printf '{"clientSecret": "<secret>"}'
exit 0
```